**What's the name of the memory tool I need to enable so that my Claude Agent SDK agent can save to auto memory?**

There isn't a dedicated one. Auto memory in the Claude Agent SDK is a directory, `~/.claude/projects/<project>/memory/`, whose contents are loaded into the system prompt when a session starts. The agent adds new memories to that directory with the standard `Write` and `Edit` tools, the same ones it uses for other files. Those two tools must be enabled for the agent to save memories. If your agent reads existing memories but never records new ones, check that `Write` and `Edit` are enabled for it.